**Two moderation jobs: live chat, and a weekly sweep of archived marketplace listings. Same Claude setup for both?**

The listings sweep can be handled more cheaply. Batched content moderation, where you place multiple messages in one prompt's context and ask Claude to assess which of them should be moderated, is meant for reducing costs when real-time moderation isn't necessary. A weekly sweep meets that condition. A live chat that needs real-time decisions doesn't, so keep one Claude API call per message there. Anthropic's Python batch example uses `claude-haiku-4-5-20251001` and covers an entire batch with one call. Larger batches can lower costs but might bring a slight decrease in quality, so expect to experiment with the size.